Dividing a skill's content into reasonable chunks, and leaving Claude to pick the ones that the current task calls for, is the main idea behind splitting a Claude skill across several files. The files that the main SKILL.md points to therefore do not have to be either-or alternatives that exclude one another. Anthropic makes this point in its November 19, 2025 guide "How to create Skills" while explaining what it calls the "menu" approach.